# How to keep chats out of future model training on Claude Free, Pro or Max

These steps apply to Claude's consumer plans (Free, Pro and Max) and to Claude Code used from accounts on those plans. Claude for Work and the Anthropic API are commercial products covered separately. The three controls differ in how much they cover.

**1. Turn off Model Improvement to cover everything.** Model Improvement is the setting in Privacy Settings (claude.ai/settings/data-privacy-controls) that lets Anthropic use your chats and coding sessions to improve Claude. You can change it whenever you like. Once it is off, Anthropic will not use your previous chats and coding sessions, or your new ones, for future model training.

**2. Delete a chat to exclude that one conversation.** Removing a chat from your chat history means that it will not be used to train future models. This suits the case in which you want to leave Model Improvement on but withdraw a particular conversation.

**3. Use an Incognito chat to exclude a conversation from the start.** Incognito chats are not used to improve Claude, and that holds even while Model Improvement is enabled.

**Know the limit of steps 1 and 2.** Both act on future training only. Data that is part of a model training run already in progress stays in that run, and data included in a model that has already been trained stays included. Neither switching the setting off nor deleting a chat reverses that.